**When the issuer's address only resolves inside the office**

Lucía maintains a cluster at a manufacturing plant. Its tokens carry an `iss` claim of `https://cluster.internal.example`, a hostname that nobody outside the plant network can reach. She wonders whether she must open it to the internet before Anthropic can trust those tokens.

That depends on the `jwks.type` she picks when creating a federation issuer, the trusted identity provider record for workload identity federation, through the Claude API's `POST /v1/organizations/federation_issuers`. With `discovery`, which is the default, and no `discovery_base` set, the issuer URL must be publicly reachable over HTTPS so that Anthropic can fetch the discovery document.

In `explicit_url` mode (keys fetched from a fixed JWKS URL) and `inline` mode (a static key set), the issuer URL is never fetched. It is only matched against the JWT's `iss` claim. Lucía chooses `inline`, supplies the keys directly, and leaves the hostname private.